**Which Bedrock endpoint do I use for Claude Opus 5.6? I'd planned on Mantle.**

Use `bedrock-runtime`. On Amazon Bedrock, Claude Opus 5.6 is available on that endpoint only, and so is Claude Sonnet 5.6. This holds unless Anthropic's docs later add Mantle for them.

The endpoint affects more than your connection settings. Because these models run on `bedrock-runtime`, its limitations determine what they support on Bedrock, so read that endpoint's documentation page for the features it lacks. One known limitation concerns automatic prompt caching: a top-level `cache_control` returns a 400 error on `bedrock-runtime`, and you need explicit cache breakpoints instead.